A comparative politics lecturer is preparing a seminar on how legislatures in Asia and the West handle similar bills. She wants to ask questions about laws and parliamentary records from several places without learning a separate website for each. Twinkle Hub, a listing in the Claude marketplace on claude.com, addresses this need. It puts government and parliamentary open data from seven jurisdictions into one queryable interface. The data includes legislation, court rulings, parliamentary records and procurement. The seven jurisdictions are the United States, the United Kingdom, Taiwan, Hong Kong, South Korea, Japan and Singapore. What is held differs by jurisdiction, so she would check the coverage of each before planning her readings. The Twinkle Hub listing page carries an "Add to Claude" link.